The demos in anthropics/claude-code-playground, the Anthropic DevRel team's GitHub repository of Claude Code setups, skills and demos, are not starter templates to fork. Their README says so directly and sends anyone who wants starter templates to a different repository, anthropics/claude-quickstarts. What the playground demos offer is a result plus the story of how it was made, showing what Claude did and how the team prompted it.